**Q: I added an allow rule for `AskUserQuestion` and one of my MCP tools, yet the Claude Agent SDK still calls my callback for both. Bug?**

That is expected for tools that require user interaction. In the Claude Agent SDK, `AskUserQuestion` goes to your `canUseTool` approval callback even when an allow rule matches. So does any MCP tool whose server sets `_meta["anthropic/requiresUserInteraction"]`, so check whether your server sets it. That MCP annotation requires Claude Code v2.1.199 or later.

These calls leave the flow at the ask rules step, before allow rules are checked. In `dontAsk` mode both cases are denied instead of reaching the callback, because that mode turns each prompt into a denial.